**Q: Someone who shouldn't have access keeps showing up under Rejected sign-ins in Claude for Government. If I hit Clear on their entry, that bans them, right?**

No. Clearing does not block anyone. **Rejected sign-ins**, on the tenant's Identity and access page, is a record of people who tried to sign in and were turned away, kept so that tenant administrators can see who is trying and failing to get in.

**Clear** deletes a single record, and **Clear all** removes every entry in the list. Both actions only remove records. If the same person tries again and is refused again, a fresh entry appears for them.